Organization owners and Claude Tag admins are the people who create, edit, and delete Claude Tag Bundles in claude.ai. One deletion is reserved for owners: a Bundle that a channel rule applies, where a channel rule applies a Bundle to channels by name. Channel managers and on-call members have narrower rights and can make limited changes to some Bundles. These are the people to ask when the Claude Tag API (beta, Claude Enterprise only) can't change a Bundle.